The founder of a language-learning startup builds video lessons on Zoom's Video SDK and pays under the Annual Prepay Monthly Usage plan. She needs to know how many API calls to plan for, but the limit tables are organized by tier rather than by her plan's name. The Zoom plugin's rate-limits reference, found in Anthropic's knowledge-work-plugins repository, maps Video SDK plans to tiers:

| Plan | Uses Limits |
|---|---|
| Pay As You Go (Deprecated) | Pro |
| Annual Prepay Monthly Usage | Pro |
| All other plans | Business+ |

Her account uses Pro rate limits, as do accounts on the deprecated Pay As You Go plan. All other Video SDK plans use Business+ rate limits. In the main REST API table, Medium endpoints allow 20/sec on Pro and 60/sec on Business+.